**Unit price rule in `bid-comparability.md`**

The bid-comparability reference of the supplier-quote-request skill, in the Claude for Manufacturing plugin, says that a quote request should require a unit price at each stated quantity, given separately. Averages and blended rates are ruled out. A quantity break is one of the order quantities that the buyer asks to have priced, and the supplier must return one line for each break requested.